The self-hosted Agent Proxy for Claude Code does not on its own stop sessions from reaching other destinations. Anthropic's beta announcement of December 18, 2026 states that unless network rules limit an organization's self-hosted runners to the proxy, Claude Code sessions on those runners can connect to other hosts directly.